**Changing a fixed field partway through a message thread**

Certain request fields, called fixed fields, can't take new values within one message thread, the beta Claude Messages API feature that is set with the `thread` parameter. Using a different value requires a new thread. A later request whose fixed field doesn't match what the thread stored is refused with a 400 status, and reading the error message shows which fields caused the refusal. Restoring the original values is the other fix. The `error_code` for this case is `thread_fingerprint_mismatch`.